**Confirming each Docker Compose host has dropped the old MCP tunnel certificate**

Before testing a Claude Enterprise MCP tunnel after changing the certificate authority (CA) of your supplied server certificate, check the Docker Compose hosts one at a time. Either of two things clears a host. One is that its containers were created again after the new files were copied. The other is a proxy log entry, timed after the copy, which you find by running the command below and which reads `TLS certificate reloaded`.

```bash
docker compose logs --since 1h mcp-proxy
```